`https://platform.claude.com/workspaces/default/agents/sessions/{session.ID}` is the address of a Managed Agents (beta) session's trace. The last segment is the ID returned when the session was created. The `default` segment is correct when the API key is in the Default workspace; otherwise, substitute your workspace ID. A C# program can print the link right after `client.Beta.Sessions.Create` returns `session`:

```csharp
Console.WriteLine($"Trace: https://platform.claude.com/workspaces/default/agents/sessions/{session.ID}");
```